**What does `rbac_group_not_found` mean when setting Claude Code managed settings?**

My request includes the beta header, yet I'm getting a 404, and the body has `rbac_group_not_found`.

**Answer:** That code, found in `error.details.error_code` with HTTP status 404, says the RBAC Group in the path isn't among your organization's groups. Look up the ID in the RBAC Groups API and check the `rbac_group_id` you pass to `POST /v1/organizations/claude_code/managed_settings/rbac_groups/{rbac_group_id}`; it should begin with `rbac_group_`. Reading the error code is worthwhile because this beta API, the Claude Code Managed Settings API for Claude Enterprise organizations, also returns `404` when `anthropic-beta: ce-claude-code-managed-settings-2026-10-06` is missing or the organization isn't enabled for the beta.